While testing a garden-planning agent, a developer runs dozens of conversations about tomato beds and frost dates. She starts to wonder whether those conversations vanish when she closes the tab or stay around somewhere.

They stay. In Claude Managed Agents (beta), sessions are stateful resources, and their transcripts persist until the developer deletes them. If she wants the old test conversations gone, she has to delete them herself.

The feature's data handling status is consistent with that. Managed Agents is not eligible for zero data retention (ZDR), and the status applies to the endpoints `/v1/agents`, `/v1/sessions` and `/v1/environments`. A single exception exists: self-hosted Managed Agents under Legacy ZDR. Unless her setup is both self-hosted and under Legacy ZDR, she should treat her garden-planning agent as outside ZDR.